A team lead wants different slices of checks at different moments: the end-to-end ones before a release, everything else during daily work, and the asynchronous ones when someone touches that code.

The Browser Use Demo in Anthropic's claude-quickstarts repository supports this through pytest markers, labels attached to tests that the `-m` option can filter on. Its test README lists three filters:

```bash
# Run only integration tests
pytest -m integration

# Run tests excluding integration
pytest -m "not integration"

# Run async tests
pytest -m asyncio
```

For the release check he uses `pytest -m integration`. During daily work, `pytest -m "not integration"` leaves the integration tests out. When a colleague changes asynchronous code, `pytest -m asyncio` selects the async tests.